**Q: I resend the complete message history when resuming, so surely Claude's sandbox files come along too?**

**A:** The history alone doesn't bring them. Files that the Claude API code execution tool writes live in its container, the sandbox where the code runs. When a turn stops with `pause_turn` (the server-side tool loop reached its iteration limit) and your manual loop resumes it without a `container` parameter, the turn runs in a new container. Anything written before the pause, such as a chart or a cleaned dataset, is gone.

To avoid that, send the last `container.id` you received as `container` on the resume request and on every request after it. Hold on to that ID even if a later response arrives without a `container`.